Infra errors scored as failures is a flaw looked for when auditing an eval, the harness of test cases and grading used to compare models, prompts or configurations on the Claude Platform. It occurs when a case breaks because of the infrastructure running the eval and the result is recorded as though the system under test had failed the task. The flaw ranks as high severity because it is likely to make the eval's numbers actively misleading, so an audit report lists it among its leading findings, ahead of issues that only add noise.